Writing 4,000 tokens to the cache with a 1-hour TTL (time to live) takes 8,000 tokens from an organization's committed input capacity on the Claude API. The same write with a 5-minute TTL takes 5,000, reading those tokens back takes 400, and sending them as ordinary input takes 4,000. The multipliers, 2.00, 1.25, 0.1 and 1, are the burndown rates of Priority Tier, a legacy tier for existing commitments. They mirror relative token pricing, though no single cache read price holds across all models. US-only inference on Claude 4.6 and later models counts input at 1.1.